**So Cloudflare carries the traffic for MCP tunnels on Claude Platform. I assume that means they can see our MCP requests and responses?**

They can't. Cloudflare operates the underlying network, while Anthropic provisions and controls the tunnel that runs over it. Payloads are protected by inner TLS, a handshake between Anthropic's back end and the proxy, which is the routing container in your network. The proxy presents a server certificate, and only you hold its private key, so the transport provider has no way to read request or response payloads.

Both the tunnel edge (Cloudflare's edge servers) and cloudflared (the connector you run) sit on the wire but handle only ciphertext. The proxy is the first point inside your network where payloads are readable. Note that this feature is in research preview.